`fallbackRan` is a boolean in the TypeScript pattern for reporting which model served a Claude API request sent with the beta `fallbacks` parameter. It is true when `response.usage.iterations` contains a `fallback_message` entry, and `?? []` supplies an empty array if `iterations` is missing.

```typescript
const fallbackRan = (response.usage.iterations ?? []).some(
  (entry) => entry.type === "fallback_message",
);
if (fallbackRan && response.stop_reason !== "refusal") {
  console.log(`Served by ${response.model}`);
}
```

The flag alone is insufficient. A fallback model can itself refuse, so the pattern reads `response.model` only when `stop_reason` is something other than `"refusal"`.